An operations director at a mid-sized retailer has been asked to suggest where an AI model might first be tried. The company runs on Azure, and he wants a short list of the kinds of work the vendor itself puts forward, so he can match them to departments.

Anthropic's Claude in Microsoft Foundry page presents four use cases for Claude: coding, customer support, productivity and financial analysis. By Anthropic's account, coding covers complex engineering tasks, and customer support covers work such as ticket triage and multi-step support workflows. Productivity includes extracting information from business emails and documents and summarizing survey responses. Financial analysis ranges from entry-level analysis to advanced predictive modeling. The director could line these four up against his engineering, service desk, office and finance teams.